Anthropic's approach to agent security, as described for its webinar "How Anthropic secures its agents," starts from the assumption that "any single layer can fail." The company calls this a harder assumption. Its stated reason is that an AI agent with real access brings three risks, namely overreach, hijacking and misuse, and that human approval alone won't catch all of them.